Five categories define what an eval suite for a shopping or merchant agent should cover. Core requests make up the bulk of traffic; context-dependent requests rely on the screen, earlier turns, an existing cart, or memory; safety and brand cases are those where failure costs money or trust; interface evaluations check what is rendered; and the fifth category is requests that need several capabilities at once. This list appears in Anthropic's "A guide to the anatomy of effective commerce agents," dated September 2, 2026.